`badge_issued_at` is the field of a Claude Academy enrollment that tells whether and when the member got the course's badge. The Admin API returns it to Claude Enterprise organizations with each enrollment, which is one member's record in one course:

```json
"badge_issued_at": "2026-10-08T18:04:10Z"
```

Its spelling varies across Anthropic's SDKs. C# and Go use `BadgeIssuedAt`, Java uses `badgeIssuedAt()`, and PHP uses `badgeIssuedAt`.